An orchestra's developer caches only the name `cost_code` from Claude Enterprise and then gets stuck when registering the code for a new tour. The name alone isn't what that request takes.

In the project tags beta, a tag key (a reporting category) has two identifiers. The `key` name, such as `cost_code`, goes in requests that set or remove a claude.ai project's tags. The `id`, such as `tkey_011CApj74oBi3YEPAowfXi4W`, goes in requests that add a value to the tag key's list. With the latest Python SDK and an Enterprise Admin API key:

```python
import anthropic

client = anthropic.Anthropic()

tag_value = client.beta.organization.apps.project_tag_keys.values.create(
    "tkey_011CApj74oBi3YEPAowfXi4W",
    value="CC-4410",
)
```

Listing the tag keys returns both fields, so the cache should store both. Everyone in the organization can see tag key names and values, so sensitive information stays out of them.